A very long log file can produce more text than a developer wants returned when Claude asks to read it. In the Claude API's text editor tool, reading is done by `view`, which accepts `path` plus an optional `view_range` and handles files (contents) as well as directories (a listing). The cap on that output is set in the `text_editor_20250728` declaration, through an optional field named `max_characters`, shown here with an example value:

```json
{"type": "text_editor_20250728", "name": "str_replace_based_edit_tool", "max_characters": 5000}
```